`claude plugin eval --help` displays the options that the `claude plugin eval` command accepts. The underlying command runs a plugin's eval suite, meaning its evaluation cases, against Claude Code and reports scored results as JSON and HTML. Its claude.com changelog entry directs readers to the `--help` flag to see the options.

```
claude plugin eval --help
```